**Level 3 accuracy in the recorded RAG run**

Level 3 of the Claude Cookbook's "Retrieval augmented generation" guide (July 2, 2024), which adds reranking of retrieved documents by Claude, reported that accuracy rose from 78% in the previous system to 85%. That recorded run used Claude 3 Haiku to generate answers and Claude 3.5 Sonnet as the judge that graded them. Absolute values are expected to differ when the evaluation is re-run on current models. The guide's opening overview separately listed end-to-end accuracy moving from 71% to 81% compared with basic RAG.